**Where to learn eval building before reducing Claude API costs**

A team that wants to lower its Claude API spend but has no way to score output quality should build that measurement first. Eval construction falls outside the Claude Cookbook's cost optimization guide, published August 9, 2026, so the guide points elsewhere for help. It suggests beginning with two items: "Demystifying evals for AI agents," and a webinar whose title is "Evals for AI agents: how product builders get the most out of every new model."